# Code review: an EKS pod sends the wrong token to the Claude API

**Change under review:** a Pod spec that enables Claude API Workload Identity Federation, where the Anthropic SDK reads a Kubernetes token from a file and exchanges it for API access. The author added no volume and pointed `ANTHROPIC_IDENTITY_TOKEN_FILE` at the path already exposed in `AWS_WEB_IDENTITY_TOKEN_FILE`.

**Blocking: this is the IRSA token.** The ServiceAccount carries the `eks.amazonaws.com/role-arn` annotation, so the EKS pod identity webhook injects a token automatically. That token belongs to IAM roles for service accounts (IRSA). Its audience is `sts.amazonaws.com`, and its purpose is assuming an AWS role and calling AWS APIs. The Anthropic exchange needs a second token, at its own path. Please add this to `spec`:

```yaml
serviceAccountName: inference-worker
volumes:
  - name: anthropic-token
    projected:
      sources:
        - serviceAccountToken:
            audience: https://api.anthropic.com
            expirationSeconds: 600
            path: token
```

And this to the container:

```yaml
env:
  - name: ANTHROPIC_IDENTITY_TOKEN_FILE
    value: /var/run/secrets/anthropic.com/token
volumeMounts:
  - name: anthropic-token
    mountPath: /var/run/secrets/anthropic.com
    readOnly: true
```

**Blocking: a variable is missing.** `ANTHROPIC_FEDERATION_RULE_ID`, `ANTHROPIC_ORGANIZATION_ID` and `ANTHROPIC_SERVICE_ACCOUNT_ID` are set, so keep them. Our federation rule covers multiple workspaces, which makes `ANTHROPIC_WORKSPACE_ID` required too.

**What the new token should contain:** it is a JWT whose `iss` is the cluster's OIDC issuer, which also signs it. With this pod in the `inference` namespace, `sub` reads `system:serviceaccount:inference:inference-worker`, following the pattern `system:serviceaccount:<namespace>:<service-account-name>`. The `aud` claim is `["https://api.anthropic.com"]`. A `kubernetes.io` claim holds the namespace plus the service account's name and uid, and `exp`, `iat` and `jti` complete the set.